**Q: We use Claude through cloud providers from Go. When did the SDK get the Vertex EU region, and is the "AWS client" just another name for the Bedrock Mantle client?**

The Anthropic Go SDK (anthropic-sdk-go) added the Vertex EU region in version 1.35.0, released 2026-04-10. The two clients you mention are separate additions. The Bedrock Mantle client, `AnthropicBedrockMantle`, arrived in 1.32.0 (2026-04-07), and version 1.36.0 (2026-04-14) changed it to use the auth header. The AWS client came later, in version 1.42.0 (2026-05-11), and it is for Claude Platform on AWS. If Claude Platform on AWS is your target, 1.42.0 is the first version with that client.